# Troubleshooting Entra ID sign-in in Claude Desktop on 3P with Microsoft Foundry

This entry covers in-app Entra ID sign-in, where users of Claude Desktop on 3P (third-party) authenticate to Microsoft Foundry through an app registration in Microsoft Entra ID. The key `inferenceFoundryAuthFlow` selects the flow, and device code is the default.

**Sign-in fails with `AADSTS65001`.** In a tenant that disables user consent, this error continues until consent is granted. Confirm that the registration has the **Azure Cognitive Services** **Delegated** permission **user_impersonation**, then select **Grant admin consent**. The app asks for that permission as the scope `https://cognitiveservices.azure.com/.default`. Every flow depends on it, because it is what gets the issued token accepted by the Microsoft Foundry resource.

**Entra ID rejects device-code sign-in.** Open **Authentication** on the registration and turn on **Allow public client flows**, which the device-code flow cannot work without.

**The `browser` flow does not complete.** Check the redirect URI under **Add a platform → Mobile and desktop applications**. It must read:

```
http://127.0.0.1/callback
```

An entry that uses `localhost` does not match. Entra ID compares scheme, host and path exactly, and the port is the only part it ignores.

**The `broker` flow does not complete.** This flow, which uses the OS identity broker, needs two items on the registration: **Allow public client flows** enabled, and the broker redirect URI for the platform added under **Mobile and desktop applications**.

**The registration is correct, and the user still cannot use the models.** Look at role assignments on the Microsoft Foundry resource. Users or groups who sign in need a role there that permits inference, such as **Cognitive Services User**.